To see what limit applies to each current Claude Enterprise member, the Spend Limits API offers a list with one row per member in `data`, alongside `next_page`. Every row has `scope`, `actor`, `amount`, `currency`, `period`, `source`, `spend_limit_id` and `period_to_date_spend`. The `actor` holds `type: "user_actor"`, `user_id`, `name`, `email_address` and `deleted`. The `source` names where the limit came from, as in this seat-tier example:

```json
{ "type": "seat_tier", "seat_tier": "enterprise_standard" }
```

An Enterprise Admin API key with the `read:spend_limits` scope gets this list from `GET /v1/organizations/spend_limits/effective`.